**Knowing how much Compliance API budget is left**

A client need not wait for a 429 to learn that it is close to the Claude Compliance API's shared limit. After the key authenticates, responses state the per-minute budget, what remains of it in the current window, and the RFC 3339 time at which the window resets. The figures may describe a different limit on Security posture responses and on the remote session list with `order_by=updated_at`, which can report their own. In order, the three headers are `anthropic-ratelimit-requests-limit`, `anthropic-ratelimit-requests-remaining`, and `anthropic-ratelimit-requests-reset`.